Rafael teaches a programming workshop and wants finished rule files that his class can read from top to bottom, instead of fragments on slides.

The hookify plugin in anthropics/claude-plugins-official ships such files. Hookify rules are markdown files with YAML frontmatter that define a pattern to watch for and a message to show when it matches, and the plugin's writing-hookify-rules skill points to complete examples in this directory:

```
${CLAUDE_PLUGIN_ROOT}/examples/
```

Three are listed. `dangerous-rm.local.md` blocks dangerous rm commands. `console-log-warning.local.md` warns about console.log. `sensitive-files-warning.local.md` warns about editing .env files.

The set lets Rafael contrast the two outcomes that a rule can have: a warning shows the message but allows the operation, while a block prevents it. The rm example blocks, and the other two warn.